When the **Certificates** list on a Claude Enterprise MCP tunnel's page shows more than one certificate authority (CA), you need a way to tell which one a given install depends on. The answer is a comparison of 64 hexadecimal characters: obtain the value for that install and look for the CA that matches it. This value is the install's CA fingerprint. You print it with a command on release 3.0.0 or later, while on anything older your Anthropic account team provides it, and no certificate should be revoked until then.